# How to Add a Tool to the Managed Agents MCP Server (TypeScript)

The quickstart in `managed-agents/mcp-server-typescript` of anthropics/claude-quickstarts serves Claude Managed Agents session primitives as MCP (Model Context Protocol) tools. Its CLAUDE.md, the file of instructions that Claude follows in the project, lays out how to extend it.

1. **Load the API reference.** When Claude is asked to extend the server, it is told to invoke the `/claude-api` skill before anything else. The skill brings in the full Managed Agents API reference, covering agents, sessions, events and environments. That reference is the source of truth for any SDK call, and the instruction is blunt: "Don't guess field names."

2. **Write the SDK call.** It belongs in `src/managed-agents.ts`.

3. **Register the tool.** Registration happens in `src/tools.ts` and takes a zod schema plus a scope. The scope is one of three values: `"agent"`, `"session"` or `"listing"`.

4. **Match the scope to the schema.** The scope is what runs the `ALLOWED_AGENT_IDS` check. If the declared scope doesn't match the tool's schema, registration throws.

5. **Filter results yourself in a listing tool.** A tool scoped `"listing"` receives no ID. It therefore has to filter what it returns in its own code, and the existing `listAgents` function shows how that is done.

Types in the project can be checked with this command:

```
bun run typecheck
```